Public clients in signing in with Claude (beta) skip the client assertion entirely. Among the client authentication parameters, `client_id` is the only one they include. This client type is not restricted in how it starts authorization: a standard authorization request, with parameters in the query string, and a pushed authorization request, with parameters in the request body, are both available to it.